AI-native engineering, as Quantium's Justin Spratt described it to Anthropic, is a way of working in which engineers can spec, build and deploy agents in days. Spratt said traditional software engineering was giving way to it, and that on Quantium's side demand for AI-native engineers and the consultants who can pair with them was increasing, not decreasing. Quantium, an Australian AI and data analytics firm, believed consulting firms and systems integrators still needed significant skills uplift to build full agentic workloads.